**Do I need to close the Anthropic client in Python?**

*Coming from database code, where I always close connections. Does the Anthropic Python SDK clean up after itself, or is that my job?*

It cleans up by default: the underlying HTTP connections are closed when the client object is garbage collected. If you want to pick the moment yourself, there are two ways. One is calling `.close()` on the client. The other is using the client as a context manager, which closes the HTTP client as the block exits:

```python
from anthropic import Anthropic

with Anthropic() as client:
    message = client.messages.create(
        model="claude-opus-5-6",
        max_tokens=1024,
        messages=[{"role": "user", "content": "Hello, Claude"}],
    )

# HTTP client is automatically closed
```

Manual closing is optional, since garbage collection handles it otherwise.